**I'm writing logging middleware and want to store something that ties each of our log lines to one Claude call. We go through Google Cloud rather than calling Anthropic directly. Is there anything in the response I can grab?**

Read the `request-id` response header. On Claude Models on Google Cloud (Anthropic managed), which is the Claude API run by Anthropic and reached through your Google Cloud project, successful responses carry that header. Your middleware can copy its value into your own log entry.

The statement covers successful responses, so write the middleware to cope when `request-id` is missing instead of assuming every response has it.